The digest skill in Anthropic's Enterprise Search plugin (GitHub repository anthropics/knowledge-work-plugins) includes a conditional instruction about memory. If the user has a memory system, identified in the skill as CLAUDE.md, Claude should use it to decode people's names and project references while building the digest, the skill's daily or weekly summary of activity across connected tools. The instruction applies only when such a memory system exists.